**The reply came from a model that appears nowhere in our config. Should I be worried?**

*We send `"fallbacks": "default"` to the Claude API.*

A response from an unexpected model is a recognized troubleshooting case for server-side fallback (beta, `server-side-fallback-2026-07-01`), and your setting is the first place to look. With `"default"`, a safety-classifier refusal sends the request to a model selected by the refusal's category. Anthropic sets that routing for each model and can change it, so the answering model doesn't have to be one you named.

For control, send a list instead. It holds 1–3 entries that run in order, one attempt each. Every entry must be a permitted fallback model for the requested model, and must differ from it and from the other entries after aliases resolve. Named entries also let you set `max_tokens`, `thinking`, `output_config` and `speed`.